The most effective route to putting generative AI into its DevSecOps platform, GitLab concluded, was to collaborate with an AI company like Anthropic. Being a company that specializes in APIs, GitLab wanted AI woven into various features "without reinventing the wheel." The partnership with Anthropic gave it access to models that were powerful, easy to use and able to integrate seamlessly with the platform. This account comes from GitLab Principal Engineer Jessie Young, quoted in Anthropic's customer story on GitLab.